A team's incident channel should see every piece of recurring work that Claude is asked to do there. Anthropic's oncall-kit, an unmaintained reference implementation on GitHub, enforces this by leaving installation to people: each routine, meaning a standing instruction to Claude, is pasted into the channel by a human and never installed silently by the kit. The text to paste is prepared during Phase 4 of oncall-setup, the kit's guided setup skill, which inserts the team's own channel names, cadences and `STACK.md` tool bindings. The template that receives those values is `templates/routines.md`.